**How can I tell from one event whether someone touched a Claude Tag Bundle's plugins, repos, or instructions?**

Read `updated_fields` on the `ccr_agent_proxy_profile_updated` event in the Activity Feed. "Proxy profile" is the feed's term for a Bundle. The value `plugin_ids` means the plugins changed, `github_installation_permissions` means the repositories changed, and `system_prompt_addendum` means the instructions changed.

For instructions, you learn only that an edit happened, because the event leaves out their text. The same event is recorded whether the edit came from claude.ai or from the Claude Tag API, which is in beta for Claude Enterprise organizations only. The Compliance API has to be on for your organization at the time of the change.